**Is Claude for Life Sciences a separate chatbot, or what does it actually do?**

It is Claude enhanced with specialized capabilities for life sciences researchers and organizations. Claude for Life Sciences connects Claude to the data sources, tools and systems that teams use daily in R&D, clinical operations and regulatory affairs. The aim is that you stop toggling between platforms and can draw insights that span the whole product lifecycle. For an organization, the intended payoff is shorter timelines from discovery through approval, while keeping the rigor and traceability that this kind of work demands.